**Q: What did it cost to re-read 10 million cached tokens on Claude Fable 5.1 at launch? I guessed $10.**

It cost $2.50. On September 1, 2026, Claude Fable 5.1 and Claude Mythos 5.1 launched with prompt cache reads (input tokens served from the prompt cache) priced at $0.25 USD per million tokens. That is 0.025x their base input price of $10 USD per million tokens. Your $10 guess comes from applying a 0.1x multiplier, which doesn't apply to these two models.

Only reads got cheaper: cache write prices were unchanged in that release. The price of a cache read differs by model, so use the figure for the specific model you call and don't carry $0.25 over to others.